**`toDisplay()` and its counterpart in a TypeScript desktop driver**

`toDisplay()` is a function you write to turn one of Claude's screenshot points into display pixels, and `toScreenshot()` does the opposite. A driver for the beta computer toolset in Anthropic's TypeScript SDK needs both whenever its screenshots differ in size from the display. Run `toDisplay()` on each `coordinate` and `start_coordinate` before acting. Run `toScreenshot()` on the position that `cursor_position` reports. Apply the same scale factor to a `zoom` `region`. Below, `display` is your own desktop wrapper.

```typescript
protected override async cursor_position(
  ctx: BetaToolsetCallContext,
  input: BetaComputerCursorPositionInput
): Promise<BetaComputerCursorPositionResult> {
  const cursor = await this.display.cursor();
  const [x, y] = toScreenshot(cursor.x, cursor.y);
  return { x, y };
}
```